A small game studio wants live video between players in a title built with Unity, and a companion app for phones is planned later. The lead programmer has the general list of Zoom configuration values but wants to know whether there is guidance for particular platforms. There is. The Video SDK environment variable reference in the Zoom plugin, a partner-built Claude plugin in Anthropic's knowledge-work-plugins repository, points to platform-specific variants for four platforms: Android, iOS, macOS and Unity. The general reference covers the standard `.env` keys, such as `ZOOM_VIDEO_SDK_KEY` and `VIDEO_SDK_TOKEN_ENDPOINT`, and its notes list the four variants. The programmer can start from the general keys, read the Unity variant for the game, and turn to the Android and iOS variants when work on the phone app begins.